Learning when a bot has joined or left a session, when an error occurs, or when users arrive is a matter of callbacks in the Zoom Video SDK for Linux. Those events reach `onSessionJoin()`, `onSessionLeave()`, `onError(ZoomVideoSDKErrors errorCode, int detailErrorCode)` and `onUserJoin`. In the example from the Zoom plugin's video-sdk/linux skill, the methods live in a class called `MyDelegate`, which is handed to the SDK object by the call below. The base class that `MyDelegate` derives from is `IZoomVideoSDKDelegate`.

```cpp
video_sdk_obj->addListener(new MyDelegate());
```